A museum's grants coordinator plans in January, but submissions run for months, and by spring his original plan no longer matches reality. In past years he rebuilt his comparison from scratch whenever an application went out.

After Claude draws his grant options chart in a Claude.ai chat, he should hover over it and choose Save as Artifact, which keeps the chart so he can come back to it mid-season. The routine is then short: submit a grant, tell Claude, and have the chart redrawn with the new landscape. The submitted grant moves to in-progress and the remaining dots re-rank. Used this way, the chart is a working surface he returns to as the season goes. He can also ask Claude to turn the deadlines into a schedule he keeps.